The `getUserFriendlyError` example in the partner-built Zoom plugin (anthropics/knowledge-work-plugins) converts Zoom REST API error codes into messages for users. Three entries of its `errorMap` object deal with sessions, permissions and request volume. Code 201 becomes "Your session has expired. Please sign in again." Code 4700 becomes "Permission denied. Please contact your administrator." Code 200 becomes "Too many requests. Please try again in a few moments."

```javascript
201: 'Your session has expired. Please sign in again.',
4700: 'Permission denied. Please contact your administrator.',
200: 'Too many requests. Please try again in a few moments.'
```